**Troubleshooting: async tool results with the SDK's message thread helper**

These entries cover the Claude Messages API's message threads (beta header `message-threads-2026-08-12`) in conversations that use async tools. A *running result* is the result sent for a call still in progress, and a *late result* is the one delivered after it finishes. Replay means sending the full conversation again in a new thread.

**Symptom: messages passed to the helper are missing after an error.**
Cause: the call to the SDK's thread helper failed before a response started. API errors count as such failures. In that situation the helper drops the messages given to that call.
Fix: send those messages again, including any tool result among them.

**Question: does the helper's replay rewrite tool results?**
No. A running result or late result is resent exactly as you originally sent it.

**Symptom: a late result gets a 404 `thread_not_found` on a thread that should still be alive.**
Possible cause: the thread is one that doesn't accept late results at all. This error is the sole indication.
Fix: when you manage `thread` yourself, replay from your own copy in a `"thread": {"type": "create"}` request that includes the result.

**Symptom: the 404 returns after a successful replay.**
Cause: replay doesn't settle the matter permanently. The new thread is subject to expiry too, and some threads reject each request that carries a later result.
Fix: handle the error on every late result. If long-running calls mean most late results would arrive after expiry, drop `thread` from the conversation.